**What goes in place of `{session_id}` when staging files?**

Finding the inputs for a self-hosted sandbox in Claude Managed Agents (beta) means reading file references from the session's `metadata`, which comes back from `GET /v1/sessions/{session_id}`. That path has one blank to fill, and a spawn script or `--on-work` handler already holds the value when it starts. It comes from the claimed work item, the queue entry that triggered the launch. Although the work item omits the metadata, it does carry the session ID, and that ID completes the request.